An MCP server whose auth server is reached through the tunnel names the tunnel issuer in its `/.well-known/oauth-protected-resource` response:

```json
{
  "resource": "https://mcp.<tunnel-id>.tunnel.anthropic.com",
  "authorization_servers": [
    "https://auth.<tunnel-id>.tunnel.anthropic.com"
  ]
}
```

The `auth` hostname comes from a gateway route like `auth: http://your-auth-server:8080`. At `/.well-known/oauth-authorization-server`, the auth server gives that URL as `issuer`, puts `token_endpoint` at `/token` and `registration_endpoint` at `/register` on the same host, and lists `code_challenge_methods_supported: ["S256"]`. Just one field, `authorization_endpoint`, stays at `https://<your-allowlisted-host>/authorize`. These pieces form the split-endpoint OAuth setup in MCP Tunnels (private beta), meant for auth servers behind a source IP allowlist.